**Computer use, browser use and memory tools and their helpers**

The computer use tool, the browser use tool and the memory tool are all listed without a beta label on Claude Models on Google Cloud (Anthropic managed), Anthropic's Claude API reached through a Google Cloud project. Their helpers have a different status. The browser and computer use SDK toolsets are in beta, and the memory tool helpers are in beta too. The advisor tool is a further Messages API tool in this offering, and it is also a beta feature.